To settle which EU AI Act risk tier an AI system belongs in, a lawyer needs to know what the system does and whether its use case falls into a regulated category. One set sequence for this starts with Article 5 prohibited practices, moves to Annex III high-risk areas, then general-purpose AI (GPAI), then limited risk, and leaves minimal risk as the catch-all. That ordering is Step 2 of the classification walk-through in `/ai-inventory`, a skill of the ai-governance-legal plugin in the anthropics/claude-for-legal repository on GitHub.